Catalog search, multi-item planning, deep research, personalization, customer care and in-conversation UI are the six areas a developer will find covered when looking for how Anthropic's customer-facing commerce agent does its work. The capabilities take the form of skills and tools. They belong to the shopping agent and are found in the repository of Anthropic's commerce blueprint.